**Q: The prompt that a diff review playground generates is just my comments in a list, with no code or file references, isn't it?**

It carries more than the comments. In the playground skill's diff review template (playground plugin, anthropics/claude-plugins-official), `updatePromptOutput()` builds text that starts with "Code Review Comments:". Each commented line then gets a "📍 file:lineNum" line, followed by "Code:" with the trimmed line content and "Comment:" with your comment. With no comments, the panel shows "Click on any line to add a comment...". The building code is:

```javascript
let output = 'Code Review Comments:\n\n';

commentKeys.forEach(lineId => {
  const lineEl = document.querySelector(`[data-line-id="${lineId}"]`);
  const file = lineEl.dataset.file;
  const lineNum = lineEl.dataset.lineNum;
  const content = lineEl.dataset.content;

  output += `📍 ${file}:${lineNum}\n`;
  output += `   Code: ${content.trim()}\n`;
  output += `   Comment: ${comments[lineId]}\n\n`;
});
```

Here `commentKeys` is `Object.keys(comments)`, and `comments` maps line identifiers to comment text.